# Code review: a `.env` guard in the TypeScript Agent SDK

The change under review adds a hook (a callback that the Claude Agent SDK runs on an agent event) to a TypeScript project.

```typescript
import { query, HookCallback, PreToolUseHookInput } from "@anthropic-ai/claude-agent-sdk";

const protectEnvFiles: HookCallback = async (input, toolUseID, { signal }) => {
  const preInput = input as PreToolUseHookInput;
  const toolInput = preInput.tool_input as Record<string, unknown>;
  const fileName = (toolInput?.file_path as string)?.split("/").pop();

  if (fileName?.toLowerCase() === ".env") {
    return {
      hookSpecificOutput: {
        hookEventName: preInput.hook_event_name,
        permissionDecision: "deny",
        permissionDecisionReason: "Cannot modify .env files"
      }
    };
  }
  return {};
};

for await (const message of query({
  prompt: "Create a .env file with the standard local development database configuration",
  options: {
    hooks: { PreToolUse: [{ matcher: "Write|Edit", hooks: [protectEnvFiles] }] }
  }
})) {
  console.log(message);
}
```

**Signature and registration: approved.** The function has the `HookCallback` type and takes `input`, `toolUseID` and `{ signal }`. It is registered in the right place, under `options.hooks.PreToolUse` in `query()`.

**Casts: keep both.** Casting `input` to `PreToolUseHookInput` gives type safety for this event. The second cast is needed because the SDK declares `tool_input` as `unknown`, and `Record<string, unknown>` makes `file_path` readable.

**Deny output: correct.** It echoes `hook_event_name` in `hookEventName`, sets `permissionDecision` to `"deny"` and supplies a reason.

**Path check: incomplete on Windows.** Lowercasing the name means that `/app/.env` and `/app/.ENV` are both denied. The split is on `/` alone, however, and Windows supplies `file_path` with backslashes. A Write or Edit call to `C:\project\.env` gets past this hook.

**Coverage: Bash is outside it.** The matcher names only Write and Edit. If Claude creates `.env` through a Bash command, the callback does not run. Where the sandbox runs, the sandbox configuration is the place to block Bash writes to the file.